**Google Cloud identity connected, federation off (Claude Tag)**

An organization can have a Google Cloud identity sitting in a Claude Tag bundle while Google Cloud federation is turned off for that organization. In that state, a request Claude sends with the identity is refused, and the way forward is to get in touch with the Anthropic account team. Claude reports the condition as HTTP 403 with the reason "request blocked: Google (gcp) credentials aren't enabled for this organization".